**A subagent switch that scripts ignored**

Yuki relies on an environment switch for forking subagents when she works with Claude Code at her terminal. She copied the same line into a nightly maintenance script, where nobody is at the keyboard, and on her older installation it didn't work there.

The variable is `CLAUDE_CODE_FORK_SUBAGENT=1`, and Claude Code 2.1.121 (April 28, 2026) made it work in non-interactive sessions. That covered two ways of running Claude Code: through the SDK and through `claude -p`.

After confirming with `claude --version` that the build machine has 2.1.121 or later, Yuki sets the variable in front of the scripted call:

```bash
CLAUDE_CODE_FORK_SUBAGENT=1 claude -p "Review yesterday's failing tests"
```

A colleague who drives sessions from the SDK gained the same support in that release.